The maintainer of an open-source commit-message generator receives a bug report: a fresh install fails on first run. The project's default configuration still names `claude-3-7-sonnet-20250219`, while existing contributors had long ago overridden it locally.

That default points to Claude Sonnet 3.7, a retired model. Anthropic announced its deprecation on October 28, 2025, and retired it on the Claude API on February 19, 2026. Retired models are no longer available for use, so a Messages API request for this ID returns a 404 `not_found_error`.

The recommended replacement for Claude Sonnet 3.7 is Claude Sonnet 5.5, whose ID is `claude-sonnet-5-5`. The maintainer changes the shipped default from `claude-3-7-sonnet-20250219` to `claude-sonnet-5-5`, runs the tool over a set of past commits to check the output, and publishes a new release.